**The identity provider is retiring its old token endpoint. My plan is a bulk update across every stored credential to set the new one. Any problem?**

An update can't do it. `token_endpoint` is one of four structural fields on a Claude Managed Agents (beta) vault credential that lock at creation. The others are `mcp_server_url`, `secret_name` and `client_id`. For each affected credential, archive the old one and create a new one with the new endpoint:

```
POST /v1/vaults/{id}/credentials/{cred_id}/archive
```

Archive first. The key (`mcp_server_url` for MCP credentials) must be unique among a vault's active credentials, and creating a duplicate returns a 409. Archiving frees that key for the replacement. It also purges the secret payload, so have the tokens ready to supply again.